**I tweaked the prompt in the chat-sdk quickstart from anthropics/claude-quickstarts. I just run the create script again to apply it, right?**

No. The Chat SDK × Claude Managed Agents quickstart has two separate scripts for two separate jobs. `setup/create-agent.ts` is one-time provisioning: it creates the research analyst agent and its sandbox environment. `setup/update-agent.ts` takes the edited config in `setup/agent-config.ts` and pushes it onto the agent you already have, as a new version. The npm commands that do these jobs are:

```bash
npm run setup          # once: creates the agent and environment, prints their IDs
npm run update-agent   # after each config edit
```

Provisioning a second time would leave you with a duplicate agent rather than an updated one.